A vault in Claude Managed Agents (beta) is the object that stores credentials for MCP server URLs, and it is attached to a session, never to the agent. In the Anthropic Java SDK, the agent receives only a server name and a URL through `addMcpServer` on `AgentCreateParams.builder()`. The session supplies authentication for that URL by naming the vault.

```java
// On AgentCreateParams.builder(): name and URL, no auth
.addMcpServer(BetaManagedAgentsUrlMcpServerParams.builder()
    .name("github")
    .url("https://api.githubcopilot.com/mcp/")
    .build())

// On SessionCreateParams.builder(): the credentials
.addVaultId(vault.id())
```